On the host machine of a genealogy website, a Google credentials file sits on disk and `GOOGLE_APPLICATION_CREDENTIALS` names it. The developer of the site's record-matching agents assumes that the self-hosted Claude Managed Agents server, installed with Docker Compose, now has what it needs.

More work remains. On a Docker Compose install, every variable and every file that forms a cloud provider's credential must be passed to the server. Here the credential has two parts, the `GOOGLE_APPLICATION_CREDENTIALS` variable and the file that it names, so both get passed. The same rule holds for AWS and Azure credentials, such as the three variables of an Azure service principal.

If passing them involves editing `.env` or `docker-compose.yml`, apply the change with `docker compose up -d`, because restarting does not reread those two files.